**Q: Length and format specs for a report from the earnings-analysis skill?**

The `earnings-analysis` skill in Anthropic's `anthropics/financial-services` repository sets these targets for an earnings update, its report on a covered company's quarterly results:

- The report runs 8-12 pages.
- The word count is 3,000-5,000 words.
- It contains 1-3 tables, which are summaries and not comprehensive.
- It contains 8-12 charts.
- The font is Times New Roman throughout.

The font rule has one exception: if the user specifies a different typeface, the user's choice applies.